**Worked Example: A Schema Change With the Supabase Connector**

Consider a developer who has added the Supabase connector to Claude and wants to change a table's structure. The connector's marketplace listing says that it supports managing development branches, creating and applying database migrations, generating TypeScript types for a schema, and accessing real-time logs for debugging, all through natural language commands. The sequence below is an illustration that pairs each request with the tools whose names match it.

**Surveying the database.** The developer asks, "What tables and migrations exist already?" The matching tools are `list_tables` and `list_migrations`, and `list_extensions` fits a question about extensions.

**Starting a branch.** Next comes, "Make a development branch for this change." That request corresponds to `create_branch`, while `list_branches` fits a check on which branches exist.

**Changing the structure.** A migration is a recorded change to a database's structure. When the developer asks Claude to write one and apply it, `apply_migration` is the relevant tool, and `execute_sql` fits a follow-up query to look at the result.

**Updating types and debugging.** The developer then asks for TypeScript types for the revised schema. If something fails, `query_logs` matches a request for logs, and the connector also offers `get_issues` and `get_advisors`.

**Deciding what happens to the branch.** Four more branch tools remain: `merge_branch`, `rebase_branch`, `reset_branch` and `delete_branch`. With `create_branch` and `list_branches`, they make up the Supabase connector's six branch tools.